**`.exe`, `.bat`, `.js`, `.jar`, `.dmg`, and `.lnk` in MCP App downloads**

The extensions `.exe`, `.bat`, `.js`, `.jar`, `.dmg`, and `.lnk` are blocked when an MCP App (an MCP server's interactive UI rendered in Claude) tries to save a file with `app.downloadFile`. That method requires `@modelcontextprotocol/ext-apps` 1.1.2 or later. A request item whose `uri` is `file:///setup.exe` or `file:///helper.js` ends in one of these extensions, so Claude refuses it. These six are examples from Claude's blocked list, not necessarily all of it; the list covers programs, installers, shortcuts, and some script types.